**Can Claude make things up? I assumed the newer models had fixed that.**

It can. Even the most advanced language models, Claude included, sometimes generate text that is factually incorrect or inconsistent with the context they were given. The term for this is hallucination. The definition covers two kinds of failure: a statement that is false, and a statement that conflicts with the material you placed in the prompt. Either one can undermine the reliability of an AI-driven product built on the Claude API. Prompting techniques help, including permitting Claude to say "I don't know," grounding its answers in direct quotes and having it verify claims with citations. These reduce hallucinations significantly without removing them entirely.